**Why Claude Code ignores an old login or API key on a machine with a managed gateway URL**

On some managed machines, Claude Code starts directly as a Claude apps gateway session and passes over any claude.ai login or API key left from earlier use. One setting that causes this is `forceLoginMethod: "gateway"`. As of September 8, 2026, when Claude Code 2.1.265 shipped, a second entry in managed settings produces the same result from startup: `forceLoginGatewayUrl`.